**Do linked Claude Enterprise organizations each enable the Compliance API?**

*Question:* We have several Claude Enterprise organizations linked under one parent. I assumed each one's Primary Owner has to turn on the Compliance API separately. Is that how it goes?

*Answer:* No. When a Claude Enterprise organization is linked to a parent organization, enabling the Compliance API falls to the Primary Owner of the parent. That one setting then applies to every linked organization, so there is no need to repeat it in each. One exception affects who does it and where: if the parent organization is enrolled in Centralized Management, a parent Owner turns the Compliance API on at admin.claude.com > API keys.